A freelance wedding photographer named Dev multiplies his year's total sales by his tax bracket on the back of an envelope and wonders whether the result is what he owes.

The gotchas file of the tax-season-organizer skill, part of Anthropic's small-business plugin, lists that shortcut as a bad pattern. Its made-up example shows the mistake:

```
Gross revenue: USD 120,000
Tax estimate: USD 120,000 × 22% = USD 26,400  ← wildly wrong
```

The good pattern applies the federal bracket rate to net profit, meaning revenue minus expenses, and only after the self-employment (SE) tax deduction has been subtracted. In the same example, USD 45,000 of expenses leaves USD 75,000 of net profit. Half of the SE tax comes off that figure before the 22% is applied. The plugin does not provide tax advice, so Dev should still have the estimate reviewed.